A tool's `description` in the Claude API is what Claude uses to decide when to call that user-defined tool. It should be detailed, and it should be prescriptive about the moment to call the tool in addition to explaining what the tool does. A sentence of this kind supplies the missing condition: "Call this when the user asks about current prices or recent events".